**Q: In Claude Code's fullscreen rendering I keep opening links and expanding tool output with stray clicks. I want to keep the scroll wheel, though. Is the mouse all or nothing?**

No, clicks can be turned off separately. Set the environment variable `CLAUDE_CODE_DISABLE_MOUSE_CLICKS` to `1` on Claude Code v2.1.195 or later. Click, drag, and hover handling go away in fullscreen rendering, so a click no longer positions the cursor, expands tool output, or opens a link, while mouse-wheel scrolling stays.

```bash
export CLAUDE_CODE_DISABLE_MOUSE_CLICKS=1
claude
```

Watch for `CLAUDE_CODE_DISABLE_MOUSE`, the variable that disables mouse tracking in fullscreen rendering. When the two are set together, `CLAUDE_CODE_DISABLE_MOUSE` takes precedence.